Over a weekend, an elementary art teacher drafts several things with Claude: a lesson plan, a hands-on activity and some rough planning notes for the month. He wonders which of these he can send to MagicSchool and whether they will be locked once they arrive.

All three fit what the MagicSchool Connector accepts. When an organization has enabled it, the connector imports classroom-ready materials such as lesson plans, activities, planning notes and reusable instructional resources into the educator's MagicSchool Resource Library. They are not frozen there. He can open them later in MagicSchool and edit them, for instance to adjust the activity before a second class uses it. To send the activity over, he could write, "Turn this activity into a MagicSchool resource I can edit and use later."